**My understanding is that Claude can create notes and tasks in Attio but can't read or change them afterwards. Correct?**

No, the tool list goes further than creation. Attio's listing in the Claude marketplace names four tools for notes: `create-note`, `get-note-body`, `search-notes-by-metadata` and `semantic-search-notes`. Three of those four are for fetching or searching notes, so reading is covered. For tasks there are three tools: `create-task`, `update-task` and `list-tasks`, which cover adding a task, changing one and listing them. Part of your belief does match the list: among the note tools, none is named for updating a note, whereas tasks have `update-task`.